To register an Idira Secure Workload Access (SWA) trust domain so its workloads can federate to the Claude API, supply a name, the trust domain's issuer URL and a `jwks` type of `discovery`:

```json
{"name": "swa-prod", "issuer_url": "https://acme.secretsmgr.cyberark.cloud/api/swa/trust-domains/prod.example.com", "jwks": {"type": "discovery"}}
```

Swap in the issuer URL of your own tenant and trust domain. The resource that these values define on Claude Platform is called a federation issuer.